A nightly Python job has Claude generate database migration scripts through a tool. One run dies with a `ValueError` traceback that points into the stream, even though the tool call itself sits inside a `try` block.

The tool sets `eager_input_streaming`, so the Claude API delivers its input without validation. When that JSON cannot be parsed at all, the Python SDK raises `ValueError` from the stream iterator, before the tool is ever called. The guard belongs around the whole `with` block:

```python
try:
    with client.messages.stream(...) as stream:
        message = stream.get_final_message()
except ValueError:
    ...  # re-issue the request, with a retry cap
```

The tool runners (beta) surface the same error from their iteration, so code that uses a runner wraps the loop. Typed API errors such as `RateLimitError` must still propagate. Malformed input often parses silently instead of raising, so schema validation is still required.